**My Zoom Virtual Agent web view on iOS loads fine, but my native message handlers never fire. What should I check first?**

The iOS troubleshooting guide in the virtual-agent skill of the partner-built Zoom plugin, found in Anthropic's knowledge-work-plugins repository, names two checks for message handlers that are not triggering. The first is timing: the `WKUserScript` (the script injected into the web view) and the handlers must both be registered before the page loads. The second is naming: each handler name has to match exactly the name that the injected JavaScript references. Confirm the registration order, then compare the names in the native code against the names in the injected script character by character.